A body-only comparison can miss a cause of failed thinking blocks on the Claude API. Suppose two captured bodies match exactly, yet the later request turned on a beta under which the API injects a tool server-side, such as code execution or the web-search fallback. The set of tools has changed, and tools are part of what the preserved-thinking prefix check compares for a replayed block. Apart from this tool-injecting case, request headers are left out of the compared prefix.